**Getting plugin edits to users without a version bump**

No version bump and no update step are needed when Claude Code reads a plugin straight from the folder where you edit it. A user either starts a new session or runs this command, and your change is visible:

```text
/reload-plugins
```

You get this behavior by hosting the plugin marketplace in a shared directory and giving the plugins relative-path sources, which Claude Code reads from the directory instead of making a copy.